A navigation menu might need its layout to change at 920px simply because that is the width where its items wrap, even though no device specification suggests that number. The example shows that generic device categories are not enough for choosing breakpoints (the viewport widths at which media queries take effect) and that the developer has to understand the particular content. Anthropic makes this argument in its October 10, 2025 article "Build responsive web layouts".